After a scheduling conference, a trial attorney has to advance a case, put a court date on the calendar and hand work to a colleague. He would like to say it all once.

The listing for 8am MyCase, the plugin connecting Claude to 8am's legal practice management software MyCase, shows that kind of request among its two example prompts for the Advanced MyCase plan, the plan on which Claude can add and update records:

- "Log 1.5 hours on the Johnson case today for drafting the motion to compel."
- "Move the Smith case to Discovery, add the March 3 hearing at 9am to the calendar, and create a task for Sarah to prepare exhibits by Friday."

The names are samples. The second prompt combines three changes in one sentence, so he can swap in his own case, date and colleague.